**Where does Anthropic post upcoming Claude retirements?**

*I'd like one URL to put in our on-call runbook. Also, a teammate swears the notice period is 30 days. True?*

Use platform.claude.com/docs/en/about-claude/model-deprecations. Anthropic announces every model retirement there before it happens, and the same page lists all API deprecations together with their recommended replacements. Your teammate's number is too low: for publicly released Claude models, the notice before retirement is at least 60 days. Two details matter for the runbook. The 60 days is a minimum rather than a fixed period, and the commitment is stated for publicly released models. If you call Claude through partner-operated Amazon Bedrock or Claude Models on Google Cloud (Google managed), add a reminder that they set their own retirement schedules.